To get events flowing on a Zoom WebSockets subscription that delivers none, start in Marketplace by confirming which topics the subscription covers, and trigger an event that belongs to one of those subscribed topics. Logging incoming messages in raw form and validating the parsing is the other recommended step. These fixes come from the "No Events Received" entry in the WebSockets troubleshooting guide of the partner-built Zoom plugin for Claude, published in Anthropic's knowledge-work-plugins repository.